Weeks into running a podcast research assistant, a developer opens its saved notes and finds overlapping files and stale episode ideas. The assistant uses the memory tool on the Claude API, which lets Claude keep files under `/memories` across conversations.

A tidiness instruction is not needed by default, because the tool description already tells Claude to keep the memory directory organized. Where clutter appears anyway, the developer can reinforce the point by adding this note to the prompt:

```text
Note: when editing your memory folder, always try to keep its content up-to-date, coherent and organized. You can rename or delete files that are no longer relevant. Do not create new files unless necessary.
```

The note covers three things: keeping content current and coherent, renaming or deleting files that have lost their relevance, and holding back on new files.